**Retry budgets for Claude API refusals**

A retry budget for Claude API refusals (responses with `stop_reason: "refusal"`) should be set for each request. The reason is that a single user turn can produce several refusals. An agent and its subagents are one example: the user speaks once, yet the agent's request and its subagents' requests may each be declined. The unit to budget for is the request, which is not the same thing as the user's turn.